**Q: Our agent on the Claude API is both too expensive and too slow. Where do I start so I'm not just flipping settings at random?**

The Claude Cookbook has one guide for each problem, and both are driven by evals, which are tests that measure how well the agent performs. "Cost Optimization on the Claude API" (August 2026) is about running agents on frontier models at production cost, and it applies the Claude API's cost levers one at a time. "Latency Optimization on the Claude API" (November 2026) tests each of the API's latency levers on a real eval, with the goal of finding the fastest agent configuration that still meets your accuracy bar. Use the August guide for the bill and the November guide for response time.